The chat pattern in the Android Contact Center examples of the partner-built Zoom plugin (anthropics/knowledge-work-plugins) makes five calls in a fixed order. It gets the service from `ZoomCCInterface`, initializes it with a `ZoomCCItem`, registers a `ZoomCCChatListener`, logs in, and finally fetches the interface.

```kotlin
val service = ZoomCCInterface.getZoomCCChatService()
service.init(
    ZoomCCItem(
        entryId = chatEntryId,
        sdkType = ZoomCCIInterfaceType.CHAT,
        serverType = CCServerType.CCServerWWW
    )
)
service.addListener(object : ZoomCCChatListener {
    override fun unreadMsgCountChanged(count: Int) {}
    override fun onClientEvent(event: ClientEvent) {}
    override fun onEngagementEnd(engagementId: String) {}
    override fun onEngagementStart(engagementId: String) {}
    override fun onLoginStatus(status: IMStatus?) {}
    override fun onError(error: Int, detail: Long, description: String) {}
})
service.login()
service.fetchUI()
```